Sketching the data model for a language-exchange app, a developer wonders whether every host's Slack login should sit in one shared pile or be kept per person. The Anthropic Java SDK's example for Claude Managed Agents vaults, the beta stores for MCP server credentials, shows the per-person layout.

Three details tie that vault to a single end user. It carries her name, "Alice", as its `displayName`. Its metadata entry `external_user_id` has the value `usr_abc123`, her ID in the developer's own system. The credential inside is labeled "Alice's Slack".

```java
var vault = client.beta().vaults().create(VaultCreateParams.builder()
    .displayName("Alice")
    .metadata(VaultCreateParams.Metadata.builder()
        .putAdditionalProperty("external_user_id", JsonValue.from("usr_abc123"))
        .build())
    .build());
```

Her login is then added with `client.beta().vaults().credentials().create(vault.id(), ...)` and `.displayName("Alice's Slack")`. The app can repeat this for each host and attach the matching vault to a session with `.addVaultId(vault.id())`.